A developer's sales-assistant agent on Claude Managed Agents reaches several outside services. She maintains a scheduled job that renews OAuth tokens and hands fresh ones to each session, and she wants to retire it.

Vaults, credential stores that Anthropic manages for you, replace that job. The flow uses the SDK's beta vault methods and has four steps:

1. Create a vault with `client.beta.vaults.create(...)`.
2. Add credentials with `client.beta.vaults.credentials.create(...)`.
3. Reference the vault on session create with `vault_ids: ["vlt_..."]`.
4. Anthropic auto-refreshes OAuth tokens before they expire and substitutes secrets at runtime.

She performs the first three steps, and the fourth happens on Anthropic's side. Auto-refresh applies to `mcp_oauth` credentials, the OAuth type for MCP tool servers, that include a `refresh` block. The secrets are added after requests leave the sandbox where the agent's code runs, so they are never placed inside it.